**Checking whether a Claude Tag reply mode was stored or defaulted**

To tell a stored reply mode from a built-in one, request Claude Tag data from the beta Claude API with `include_inherited=true`, as on List Slack Workspaces, and look at where the value is attributed. An attribution to the channel shows that the channel stores a mode. An attribution of type `default` shows that no mode is stored. The place to read this is the `reply_mode` member of the `sources` object.